**X-ray reads in the code-modernization plugin**

An x-ray read is a feature of the live pane (early access) in the code-modernization plugin for Claude Code. It applies when Claude reads a file in the code of the system being modernized, which lives under `legacy/<system>/` and is followed through a symlink. The findings the analysis has already made about that file travel with the read as context visible only to the model.

The attached note covers the callers, callees and data stores recorded in the map, the business flows passing through the file, and the rules in `BUSINESS_RULES.md` that cite it. If the read was a window of lines, the rules are narrowed to those lines. The note also flags any rule a reviewer disputed and says whether the file has been transformed already.

A same-stack uplift adds three items: the module's baseline (what the tests did on the old runtime), the module's standing in the working copy, and the deltas under which the catalog cites the file. Failures on the source runtime belong to the oracle, so they are reproduced, not fixed.

The pane's README says the model thereby stops re-deriving what three stages worked out and stops labelling as dead any code the map knows is reached. When a read misses because a cited path was taken from the workspace root, it is told the file's location under the legacy root. The pane lists each such read with a short note.

Review decisions feed into these notes. A rule marked wrong is not used as a test oracle, and a high-priority rule under discussion halts the build commands until settled. Both appear under **Attention** in the pane, and later x-ray notes mention them.